**payroll-prep: overlapping timesheet entries**

The payroll-prep skill, part of Anthropic's Small Business plugin, sets rules for how Claude normalizes timesheet hours into one row per person per day. Its rule on overlaps reads: "Overlapping entries for one person are never merged automatically — they are flagged". Claude is thus told to point out the overlap and to leave the entries uncombined.